The plan for a hotel group's revenue tool looks settled: run on Amazon Bedrock, let one agent set room-rate proposals, and have it ask a second model for an opinion before it finalizes them. The developer drafts this Claude Managed Agents configuration:

```json
{
  "multiagent": { "type": "multiagent_20261001" }
}
```

Neither part of the plan is available on that platform. Multiagent orchestration is in beta on Amazon Bedrock, but an agent's `multiagent` block there accepts only the `coordinator` type. The `multiagent_20261001` type shown above isn't offered, and neither are advisor models, which a session's primary thread consults mid-turn for guidance.

Staying on Bedrock means designing around `coordinator` with no advisor. The same beta (header `managed-agents-2026-04-01`) also runs on the Claude API, Claude Platform on AWS, and Claude Models on Google Cloud (Anthropic managed).